**`BetaFallbackParam`, `Optional.empty()` and `Nullable::Null` for a null fallback speed**

These names are how four Claude SDKs send `speed` as `null` on a fallback entry, which identifies a model that takes over a refused request. C# and PHP build a `BetaFallbackParam`, Java passes an empty `Optional`, and Rust uses `Nullable::Null`. For server-side fallback, `null` selects standard speed under the `server-side-fallback-2026-07-01` beta, whereas `server-side-fallback-2026-06-01` reads it as not set.

```csharp
new BetaFallbackParam(model) { Speed = null }
```

```java
.speed(Optional.empty())
```

```php
BetaFallbackParam::with(model: $model)->withSpeed(null)
```

```rust
Nullable::Null
```